After a merger, a systems administrator at a logistics firm has to create new organizational units in Zoom, see who is in each one, and assign people. She asks which permissions her script needs and whether several variants exist.

For Zoom User Divisions, the granular OAuth scopes reference in the partner-built Zoom plugin (anthropics/knowledge-work-plugins) lists exactly one scope per endpoint, and every one ends in `:admin`. No unsuffixed or `:master` forms appear. Scopes are the OAuth permission strings tied to each API endpoint:

```
Create a division       division:write:division:admin
Get a division          division:read:division:admin
List divisions          division:read:list_divisions:admin
Update a division       division:update:division:admin
Delete a division       division:delete:division:admin
List division members   division:read:member:admin
Assign a division       division:write:member:admin
```

Her three tasks map to `division:write:division:admin` for creating, `division:read:member:admin` for viewing members, and `division:write:member:admin` for assigning.